**Q: Honestly, plenty of projects get by with a few people making calls informally. Why did MCP bother with formal governance?**

The case was made in SEP-932, the Specification Enhancement Proposal on Model Context Protocol (MCP) governance created on 2025-07-08. It argued that informal decision-making lacked four things as adoption and complexity grew. Transparency was missing because community members couldn't clearly see how decisions were made. Contributors had no defined participation pathways for influencing direction. Accountability was absent, with no formal structure for resolving disputes or contentious issues. Ad-hoc processes also could not scale with a growing community and rising technical complexity.

Without formal governance, the proposal saw four risks: fragmentation of the ecosystem, unclear or inconsistent technical decisions, reduced community trust and participation, and an inability to manage contributions effectively at scale.